**Long-lived processes and scroll state in mods**

*Q: I'm writing a mod for Claude Code. Two things I couldn't figure out: keeping a child process alive, and knowing whether the person has scrolled up in the transcript. Are either of those possible?*

Both are, starting with Claude Code 2.1.336, which came out on December 3, 2026 and added two capabilities for mods:

- `$.process.open` holds a long-lived child process, which covers your first need.
- `view.isScrolledBack` tells the mod when the fullscreen transcript is scrolled away from the bottom.

The second one is about the fullscreen transcript in particular. If your mod can't find either name, run `claude --version` and check that the installed version isn't older than 2.1.336.